**A personal marketplace with the organization's marketplace name**

Plugin ids in Claude Code have the form `<name>@<marketplace>`, so someone who registers their own marketplace using the organization's marketplace name ends up with an id equal to the organization's. The sec-default mod then grants that plugin its `tool.register` exemption, the one for ids turned on in managed `enabledPlugins`. What the plugin gains is the standing that all plugins had before sec-default's hold was introduced. An organization can shut this route today through managed settings that permit no other marketplace source, using `strictKnownMarketplaces`.